**For the security contact on the vendor-link application, can we list someone at an outside firm who uses that firm's email address? Or our own security lead, who only works business hours?**

Neither option meets the requirements as you describe them. When you apply for zero data retention or Enterprise Frontier Safeguards (in beta) from a vendor's link to Anthropic's Verification Portal, the security contact must satisfy two conditions. The contact has to be reachable 24/7, which rules out business-hours-only availability. The contact also has to be on your company's email domain, which rules out an address at another firm's domain. Ask your security team early to name a contact that meets both.